**Helm or Compose for the tunnel stack?**

Let the place you deploy settle it. The tunnel stack is the pair of components, cloudflared and Anthropic's proxy, that runs in your network for an MCP tunnel on Claude Platform (research preview). On a Kubernetes cluster, install it with the Anthropic Helm chart. On a single host such as a VM, or for local testing, use Docker Compose. If this is your first tunnel, do the quickstart before either production route: it uses Docker Compose with a sample MCP server and is the shortest way to see a tunnel working locally.